Wedding planners using a new app have an agent that tidies seating drafts, looks up vendors and emails invitations to the whole guest list. The developer wants a simple rule for which actions go ahead and which wait for the planner.

Claude Managed Agents (beta) handles this with a permission policy on each tool. The policy determines what the server does with a call: allow it, hold it for your approval, or evaluate it. Start with `auto`, the evaluating option, on most tools. Move a tool to `always_ask` in two cases. One is when you cannot undo what it changes outside the sandbox. The other is when end-user text that you relay, or text inside a tool result, should not be enough to make it run.

Sent invitations cannot be recalled, so the email tool gets `always_ask`. Editing a seating draft in the sandbox can stay on `auto`.